An observability engineer charts how large Claude Code's requests are across two teams. The numbers don't line up for similar work, and one of the teams writes most of its prompts in Japanese. He had assumed that every size was in bytes.

The unit depends on the logging mode. On the OpenTelemetry event `claude_code.api_request_body`, which Claude Code logs when `OTEL_LOG_RAW_API_BODIES` is set, `body_length` reports the untruncated body length. With `OTEL_LOG_RAW_API_BODIES=file:<dir>` (file mode) it is measured in UTF-8 bytes. With `OTEL_LOG_RAW_API_BODIES=1` (inline mode) it is measured in UTF-16 code units.

One team runs file mode and the other runs inline mode, so his chart mixes two units. He can move both teams to one mode or plot them separately. In either mode the figure describes the whole body, even when the inline `body` attribute was cut at the content limit.